A father watches his teenage daughter spend her weekends making a silly web game and wonders whether the time would be better spent on something more serious. He would like to hear how someone who runs a software company sees hobby projects.

Peter Szalontay, Co-Founder & CEO at Lazy AI, gave his company's view in Anthropic's case study of Lazy AI, a platform that uses Claude to let people build web apps through conversational prompts. “We believe that the best way to learn is through fun passion projects,” he said. He added: “What we think of as fun or as a personal project can often lead to innovation, and many fun projects can turn into successful businesses.” This is a stated belief of Lazy AI, and it has three parts for the father to weigh: passion projects teach best, they can often lead to innovation, and many can become successful businesses.